**Q: This one confuses me. If my market size is a range and my growth rate is also a range, how does the pitch-deck skill in Anthropic's Pitch Agent plugin arrive at a consensus forecast?**

It takes the midpoint of the size range and applies the consensus CAGR (compound annual growth rate) to it. The method is called projection consensus in `calculation-standards.md`, the skill's calculation reference in the anthropics/financial-services repository. In the file's example, the size range is $15-22bn, so the midpoint is $18.5bn, and the CAGR consensus is 16-17%. The midpoint is grown for 6 years at each end of that CAGR range:

```
At 16%: 18.5 × (1.16)^6 = $45.1bn
At 17%: 18.5 × (1.17)^6 = $47.5bn
```

Those two results give a consensus projection of $45-48bn.